**How do I stop Claude Sonnet 5 from producing that "AI slop" look, with Inter and purple gradients?**

Add a short directive to the system prompt that bans the generic patterns and asks for distinctive ones:

```text
<frontend_aesthetics>
NEVER use generic AI-generated aesthetics like overused font families (Inter, Roboto, Arial, system fonts), cliched color schemes (particularly purple gradients on white or dark backgrounds), predictable layouts and component patterns, and cookie-cutter design that lacks context-specific character. Use unique fonts, cohesive colors and themes, and animations for effects and micro-interactions.
</frontend_aesthetics>
```

With Claude Sonnet 5, the snippet pairs well with a concrete design spec or with asking for design options before building. For fuller guidance, see the frontend-design skill in the anthropics/claude-code GitHub repository, at `plugins/frontend-design/skills/frontend-design/SKILL.md`.